Nadia is a site reliability engineer whose organization has connected storage of its own to Anthropic's platform. She wants to handle that setup from the team's Go tooling, and she wants an alert when the storage fails and another when it comes back, without someone checking by hand.

Version 2.14.0 of the Anthropic Go SDK (anthropic-sdk-go), released on 2026-11-23, added External Storage to the Admin API beta. It also added webhook events for external storage failure and for recovery. Nadia can upgrade to 2.14.0 or later, reach External Storage through the SDK, and have her webhook handler open an incident on the failure event and close it on the recovery event. In that release, External Storage was part of the Admin API beta, not the generally available surface.